**Q: I heard Claude has a speed-up option that guarantees 2.5 times faster responses for no extra charge. Is that accurate?**

Not quite. The option is called fast mode, and it costs more: Anthropic's pricing page lists it at 2x standard pricing. The speed figure is also an upper bound. Anthropic's wording is "up to 2.5x faster speeds", which is a maximum and not a guaranteed rate.

The page names two models for fast mode, Claude Opus 5.5 and Claude Fable 5.2. With either of those two models, fast mode means paying double the standard price in exchange for speeds that Anthropic says can reach 2.5x.